`CLAUDE.md` and `matters/` anchor the data layout of `litigation-legal`, the Litigation Counsel Plugin in Anthropic's claude-for-legal repository. `CLAUDE.md` holds the house practice profile, and `matters/_log.yaml` is the portfolio ledger with one entry per matter. Each matter has its own folder:

```
matters/
├── _log.yaml
└── [matter-slug]/
    ├── matter.md
    ├── history.md
    ├── chronology.md
    └── legal-hold-v[N].docx
```

`matter.md` records intake, theory and posture. `history.md` is an append-only event log, `chronology.md` is an advocacy-facing timeline built on demand, and the `legal-hold-v[N].docx` files are hold notices.